File transfers in Claude are limited to certain connectors: where the feature is available, a directory listing that meets the requirements can use it, and custom connectors added by URL can't. Being listed in the Anthropic Directory isn't enough in one specific case. If the MCP server is multi-tenant and users supply their own address when they connect, for example one matching `{tenant}.mcp.example.com`, Claude transfers no files for it. That exception covers any directory listing submitted with a URL pattern for per-tenant URLs.